**Three extensions stated outright on an MCP tunnel CA**

Relying on a distro's `openssl.cnf` leaves a CA's extensions up to local defaults. The manual Docker Compose flow for MCP tunnels on Claude Platform (research preview) avoids that dependency by declaring `basicConstraints=critical,CA:TRUE`, `keyUsage=critical,keyCertSign,cRLSign` and `subjectKeyIdentifier=hash` on the command line, which lets the CA satisfy the certificate requirements on any distro. Each one is passed with its own `-addext` option, appended to `openssl req -x509 -newkey rsa:2048 -nodes -keyout data/ca.key -out data/ca.crt -days 3650 -subj "/CN=mcp-tunnel-ca"`, the command that creates the self-signed CA.